Before starting a two-week job, a contractor hired by a ski resort must email the client a list of the access he needs. His task is to let the resort's Azure-hosted snow-report writer call the Claude API with its Azure identity.

The feature is Workload Identity Federation (WIF) with Microsoft Entra ID, and his list has four items:

- An Azure subscription with permission to assign managed identities, or to configure Entra Workload Identity if the code runs on Azure Kubernetes Service (AKS).
- Permission to create one app registration and service principal in the Entra tenant. This is the shared Claude API audience, and no token request succeeds until it exists.
- The tenant ID, shown in the Azure portal under **Microsoft Entra ID → Overview → Tenant ID**.
- Permission to create service accounts, federation issuers and federation rules in the Claude Console for the resort's Anthropic organization.